Adaptive thinking at `max` effort, zero-shot prompting and the removal of blocked or unanswered questions are the conditions behind Claude's published per-language scores. The exclusions, which cover questions stopped by safety classifiers or left without an answer, amount to at most 1.7 percent per score. Results appear for 15 languages, English included, on Claude Haiku 5.5, Claude Sonnet 5.6, Claude Opus 5.6 and Claude Fable 5.2. The benchmark is Global-MMLU, the 42-language extension of MMLU.